An events planner has a Python script that builds a guest workbook, and one column joins several names into a single cell. After the workbook is recalculated, that whole column shows `#NAME?`, although the function name is spelled exactly as it appears when typed into Excel.

Anthropic's xlsx skill, in the anthropics/skills repository, explains the cause. Excel stores the names of post-2007 functions with a prefix, and its interface hides that prefix. The Python package openpyxl writes a formula into the file's XML verbatim, so a bare name stays bare and yields `#NAME?`.

According to the skill, six post-2007 functions work, but only with the `_xlfn.` prefix:

```
_xlfn.TEXTJOIN
_xlfn.CONCAT
_xlfn.IFS
_xlfn.SWITCH
_xlfn.MAXIFS
_xlfn.MINIFS
```

The planner's formula therefore has to use `_xlfn.TEXTJOIN` in place of `TEXTJOIN`.